**Drug Trial or Device Trial: What Changes in Step 4 of the Clinical Trial Protocol Skill**

The clinical trial protocol skill in Anthropic's life-sciences repository serves both drugs and devices. Step 4 (`04-protocol-operations.md`) handles the two differently in a few places.

| Item | Drug trial | Device trial |
|---|---|---|
| Product-specific regulation cited | 21 CFR Part 312 | 21 CFR Part 812 |
| Device-specific references | Not included | 5-10 references |

The example metadata template has a `regulatory_pathway` field whose value is IDE or IND. The skill's example abbreviation list expands IND as Investigational New Drug and IDE as Investigational Device Exemption. That list also gives PMA as Premarket Approval, IFU as Instructions for Use, and CFR as Code of Federal Regulations.

Device protocols get an extra reference category. It covers the predicate device's FDA 510(k) Summary with its K number, the FDA De Novo Classification Order with its DEN number, the FDA device classification with its product code, and FDA Class II Special Controls Guidance for the device type.

The remaining regulatory references are shared: 21 CFR Part 50 (Protection of Human Subjects), 21 CFR Part 56 (Institutional Review Boards), ICH E6(R2) Guideline for Good Clinical Practice (November 2016), and the WMA Declaration of Helsinki (2013), plus further relevant FDA or EMA guidance. In the abbreviation examples, ICH is International Council for Harmonisation, GCP is Good Clinical Practice, IRB is Institutional Review Board, and ICF is Informed Consent Form.

Other metadata fields look the same either way. `enrollment_target` is filled from the sample size calculation's `adjusted_n_total`, and `waypoint_files` points foundation to `02_protocol_foundation.md`, intervention to `03_protocol_intervention.md`, and operations to `04_protocol_operations.md`.